Two partners in a bicycle repair shop disagree about what it means to be good at using AI. One says it is all about speed. The other cares about whether the results are right and whether customers are treated fairly. They need a shared definition before training their staff.

The Claude Academy course "AI Fluency for small businesses" gives them one. It defines AI Fluency as the ability to use AI in ways that are efficient, effective, ethical and safe. All four qualities belong to the definition, so each partner holds part of it: efficiency is on the list, and so are effectiveness, ethics and safety. When a mechanic uses Claude, Anthropic's AI assistant, to draft a repair estimate message, the partners can ask four questions about that use: was it efficient, was it effective, was it ethical, and was it safe?